**Pull request description: eval columns for the model migration**

*Why.* We are moving our warranty-claim screener, a Claude API app, to a new model. It returns structured output that marks each claim eligible or ineligible. The eval, built with `/claude-api build-eval`, showed only a grade per case, which is too little for a deploy decision.

*Per-case flags.* The runner can log side-channel metrics, which are measurements recorded alongside output quality. This change selects three:

- whether the model refused
- whether it hit `max_tokens`
- format adherence, which applies here because the output is structured

With these, a reviewer can tell a wrong eligibility call apart from a refusal, an output that reached the token limit or a malformed result.

*Where reviewers will see them.* Selected metrics become `perf_fields`. They show up as columns in the report's full viewer, and also in hillclimb's status table once we start iterating on the prompt against this eval.

*Grading columns.* The claims are labeled positive (eligible) and negative (ineligible), so each confusion-matrix cell now has a column of its own. The warranty manager can then see how the two models trade one kind of error for another, and decide whether wrongly approved claims or wrongly rejected ones matter more.

*Deliberately left out.* There is no cost column yet, because nobody on the team needs it for this review. We lose nothing by waiting. The runner records `model` and `usage` for each case whatever is selected, so `cost_usd` can be added later if finance asks to compare the two models.

*Reviewer request.* Open `report.html` and confirm that these columns are enough to approve or block the migration.